**Anything in Attio's Claude integration for seeing who's on my team? And how many tools are there overall?**

Three tools relate to the workspace and to identity: `list-workspace-members`, `list-workspace-teams` and `whoami`. The first two are named for listing the members and the teams of a workspace, and `whoami` is the identity tool. They are part of a total of 23 tools named in Attio's listing in the Claude marketplace. The other 20 deal with CRM records and attributes, notes, tasks, emails, call recordings and meetings, with names such as `search-records`, `create-note` and `list-tasks`.